**Why does a trivial ticket trigger a full investigation?**

*Our Claude Opus 5 support bot has a fixed checklist and a "reason step by step" block. I was taught both are best practice, yet simple tickets burn tool calls.*

Anthropic's example run of `/claude-api prompt-audit`, the Claude Code command that finds text written for another model, flagged both patterns in a support-desk prompt targeting Claude Opus 5. It reported that a `<scratchpad>` plus "reason step by step" is now a request parameter rather than prose. It also found that a mandatory 6-step procedure, combined with "investigate fully even when the ticket looks simple," forced four tool calls on a "where's my package" ticket. The audit described the scaffold and the script as fighting the model instead of steering it.